**Batch processing and data retention on the Claude API**

Batch processing, at `/v1/messages/batches`, runs asynchronously and needs storage, with a retention period of 29 days. It is therefore not eligible for zero data retention (ZDR), whether Legacy ZDR or the beta Enterprise Frontier Safeguards (EFS) ZDR, and it is not eligible for HIPAA readiness. For some organizations, the Batch API also refuses new batches under EFS ZDR or when Anthropic Human Review is off.